**I hash the response from the artifact content endpoint and it never equals the `md5` in the metadata. What am I doing wrong?**

You're probably hashing the whole response body. The Claude Enterprise Compliance API's artifact content endpoint returns a JSON object with the version's text in `content`, alongside `title` and `artifact_type`. Get artifact metadata calculates `size_bytes` and `md5` over the UTF-8 encoding of that text alone.

Parse the JSON, take the `content` value, encode it as UTF-8, and compare its byte length and MD5 digest with the metadata. Use the same `version_id` for both calls, since each version of an artifact has its own.